**What do I actually create in Sentry for Claude Tag?**

*First time doing this. Claude Tag is asking for a Sentry token and I'm not sure which kind or where to make it.*

Create an internal-integration token. In Sentry, open Settings → Developer Settings → Internal Integrations and make it there. Scope the token to the projects Claude should read, and don't use a user auth token for this. That token is the credential the Claude Tag Sentry connector uses, and it goes into the "Claude's auth token" field of the connect form. Sentry's own walkthrough for creating it is at https://docs.sentry.io/integrations/integration-platform/internal-integration/.